**Q: I've had Go on my laptop for a while and haven't updated it. Any version will do for the MCP weather server tutorial, right?**

A: Not any version. The Go version of the Model Context Protocol (MCP) "Build an MCP server" tutorial, which builds a weather server, requires Go 1.25 or higher. Check what you have by running:

```bash
go version
```

If the reported version is below 1.25, or Go isn't installed at all, download and install it from go.dev at https://go.dev/dl/. Run `go version` again afterwards to verify the installation, then move on to creating the `weather` project and installing the MCP Go SDK.